A working group's leads and the sponsor of a Model Context Protocol (MCP) Specification Enhancement Proposal (SEP) can open the SEP's pull request for its author. This applies when the author cannot open pull requests on the specification repository. One of the leads or the sponsor opens the pull request and names the author in it. Numbering works as usual, so the SEP takes its number from that pull request.